`var apierr *anthropic.Error` declares the target variable that Go code uses to inspect a failed Claude API call. Its address goes to `errors.As` as the second argument, and a true result means the variable now holds the Go SDK's error for a non-2xx response. Only then is `apierr.StatusCode`, the HTTP status, read.

```go
var apierr *anthropic.Error
if errors.As(err, &apierr) {
    status := apierr.StatusCode
    _ = status
}
```